A coding bootcamp gives students a Python script that demonstrates refactoring with Claude Opus 5.5. In live sessions, the class loses focus while long rewrites finish, so the instructor wants the smallest change that speeds up the output.

Fast mode needs one extra argument on the regular Messages call in the Python SDK. Passing `speed="fast"` requests up to 2.5x higher output tokens per second, at premium pricing, from the same model:

```python
import anthropic

client = anthropic.Anthropic()

response = client.messages.create(
    model="claude-opus-5-5",
    max_tokens=4096,
    speed="fast",
    messages=[
        {"role": "user", "content": "Refactor this module to use dependency injection"}
    ],
)

for block in response.content:
    if block.type == "text":
        print(block.text)
```

The loop prints the blocks in `response.content` whose `type` is `"text"`. Before trying another model, the instructor should confirm that it has fast mode on the platform in use and whether it needs the `fast-mode-2026-02-01` beta header. On Microsoft Foundry, `speed` is left out.